**MCP client safeguards around tool results and calls**

A Model Context Protocol (MCP) client SHOULD, under specification version 2026-07-28, validate tool results before passing them to the LLM. It SHOULD follow the `$ref` resolution requirements when validating tool inputs and outputs against `inputSchema` and `outputSchema`, the schemas a tool declares for its arguments and its structured results. The client SHOULD also implement timeouts for tool calls and log tool usage for audit purposes.